Three failed logins in, a freelance developer is about to delete his key pair, generate a new one and try again. He is publishing a calendar MCP server under his own domain and has not yet read beyond the first line of the error.

With the official MCP Registry (in preview), that is the wrong order. When `mcp-publisher login dns` or `mcp-publisher login http` fails, the first step is to check the published proof record before changing keys or retrying. The proof record is the `v=MCPv1; k=...; p=...` line held in a DNS TXT record or in the `/.well-known/mcp-registry-auth` file.

He should also read the detailed error the Registry returns. A fetch failure and a signature mismatch have different causes, and the error text tells him which of the two he is facing.